**Claude Code 1.0.69 and Opus 4.1**

Claude Code 1.0.69, released on August 5, 2025, upgraded the Opus model to version 4.1. That model upgrade was the only change its release note listed. It followed version 1.0.68 of August 4, 2025, by one day. Running `claude --version` prints the installed version of Claude Code, which can be compared against 1.0.69.

```bash
claude --version
```